A lab manager would like Claude to look through the group's shared equipment database and the comments that colleagues left on it. He hesitates, because he does not want entries edited just because he asked a question about them.

The `actvox` skill in the ActVox plugin for Claude fits this request. It is meant for times when a user wants Claude to read or update an ActVox workspace, including pages, databases, comments, files or assigned tasks. The skill reaches the workspace through the actvox MCP server, the plugin's channel for reading and writing ActVox content. Its order of work addresses the manager's worry: it inspects first and writes only when the user asks. He can have the database and comments read now, then request an update separately once he knows what should change.